**Which JWT each platform supplies to Workload Identity Federation**

Workload Identity Federation (WIF) replaces a static Claude API key with an exchange: the workload presents a JWT signed by its own identity provider, and Anthropic returns a short-lived access token. The exchange is the same everywhere, but the origin of the JWT varies. Anthropic publishes eight provider guides, for AWS, GitHub Actions, Google Cloud, Idira Secure Workload Access, Kubernetes, Microsoft Entra ID, Okta and SPIFFE. Every guide answers three questions: where the JWT comes from on that platform, what its claims look like, and which issuer and rule configuration to register.

Two providers give you a choice of token. On AWS, a workload can present an STS web identity token or an EKS projected service-account token. With Microsoft Entra ID, it can use Managed Identity through the Azure Instance Metadata Service (IMDS) or Entra Workload ID on AKS.

Four more have one route each. A CI workflow on GitHub Actions presents the Actions OIDC token. A Google Cloud workload presents a Google-signed identity token obtained from the metadata server. An Okta service application gets its token through the client-credentials flow. Kubernetes clusters that are self-managed or on-premise use projected service-account tokens.

The remaining two guides concern SPIFFE, whose JWT-format identity document is the JWT-SVID. A workload that holds JWT-SVIDs can federate to the Claude API no matter which of these issued them: SPIRE, Idira Secure Workload Access, or another conformant issuer. Idira Secure Workload Access has a guide of its own, and the SPIFFE guide covers SPIRE and other conformant issuers.

WIF applies to workloads that call the Claude API directly. A workload that calls Claude through a cloud platform's own endpoint uses that platform's credentials instead.